Prompt scaffolding, meaning process instructions such as forced reasoning or required plan files, may not drive the cost of a Claude-powered app even when the model follows it. In one measured case, an engagement census (a count of which instructions were actually followed) found the forced-reasoning ritual fully ignored and the plan-file instruction obeyed in 17 of 20 runs. Deleting all of it saved nothing. Per-run cost was bound by turn count and context growth, not by the text of the prompt's opener.